To work with Memory Stores through an Anthropic SDK, a developer does not pass any beta header by hand. Memory Stores belong to the Claude Managed Agents beta and require `agent-memory-2026-07-22`, a different value from the one used for agents and sessions. The SDK picks that memory header itself whenever the method being called sits under `client.beta.memory_stores`.